**Running a Claude-written mod when hot reloading stays off**

After Claude Code gives up asking to enable hot reloading, a mod that Claude writes in that interactive session doesn't load. You can still run it in two steps. First, copy its directory out of the mods folder, for example to `~/mods/git-branch`. Second, open a new session from your shell and pass that location with the `--plugin-dir` flag, as in `claude --plugin-dir ~/mods/git-branch`.